**Decision guide: which capability field to check in the beta Models API**

Every model returned by the Claude API's beta `GET /v1/models` has a `capabilities` object, unless that field is `null`. Keys for all known capabilities are always present, so the test is the value of `supported`, not whether a key exists.

| You plan to | Check under `capabilities` |
|---|---|
| Use the Batch API | `batch` |
| Generate citations | `citations` |
| Send image content blocks | `image_input` |
| Send PDF content blocks | `pdf_input` |
| Use structured output, JSON mode or strict tool schemas | `structured_outputs` |
| Use the web search tool | `server_tools.web_search` |
| Use the code execution tool | `server_tools.code_execution` |
| Let executed code call the request's other tools | `code_execution` |
| Send the top-level `compaction` parameter | `compaction` |
| Use a context management strategy | `context_management` |

Two pairs of fields are easy to confuse.

The first pair shares the name `code_execution`. The nested entry reports the tool. The top-level entry reports whether code run in that tool can call other tools in the request, which is how programmatic tool calling and dynamic filtering for web search and web fetch work.

The second pair concerns compaction. Server-side compaction is reported by `compaction`, along with the accepted `compaction.type` values such as `summarize`. The strategy `compact_20260112` sits under `context_management` instead, beside `clear_thinking_20251015` and `clear_tool_uses_20250919`.

Server tool flags are broad. The parent `server_tools.supported` needs only one of the two tools, and each tool's entry needs only one supported version. An organization may still see a supported tool rejected, for instance after an admin turns web search off.